**I'm basing my in-container SDK worker on Anthropic's sample code, and it expects an environment key that my container doesn't have. Did I misconfigure our self-hosted Claude Managed Agents server?**

Your container is set up correctly, and the sample is what needs changing. The documented samples for running the SDK worker inside the sandbox read the environment key. In production on a self-hosted server, a session's container is deliberately not given `ANTHROPIC_ENVIRONMENT_KEY`, because the server accepts that key for every session in the environment.

What the container receives is the work item's secret, valid for its one session, in a file whose path is in `ANTHROPIC_WORK_SECRET_FILE`. The samples therefore don't work as written. Adapt them instead of adding the key to make them run.